**Can Claude Code sessions that I start from the web or my phone run on our own hardware?**

*We're on a Team plan and have spare build servers. I'd like Claude Code sessions to run there.*

Yes. Claude Code 2.1.224, released August 7, 2026, added self-hosted environments for Team and Enterprise plans. This command turns your own machines or containers into a place where Claude Code web, mobile, and desktop sessions can run:

```
claude self-hosted-runner
```

One later change matters on Windows. Version 2.1.229 (August 12, 2026) made the self-hosted runner require an explicit `--base-dir` at startup there, because Windows has no default checkout directory. Run `claude --version` on each machine to see which release it has.